The list of Claude connectors for legal organizations in Anthropic's legal industry guide includes three categories beyond contract, document, research, deal room and e-discovery tools. Under legal AI assistants, skills and expert network, it names Harvey, Legora, LawVu and SolveAI. Productivity and collaboration covers Asana, Google Workspace, Microsoft 365, SharePoint and Slack. Public service covers Free Law Project, Courtroom5, Descrybe and Boardwise. A connector gives Claude access to a specific data source.